Retyping the same browser request is avoidable. A user of Claude in Chrome (paid plans, Chrome browser) can tell Claude to keep a workflow that went well, then launch it later by typing / and picking it. What gets saved depends on the side panel: it is normally a skill, while anyone still on the classic side panel stores it as a shortcut.